**The second of four actions failed: what happens to the rest?**

They are not run. When a Claude API response from `computer_toolset_20260801` holds four `tool_use` blocks, the application executes them one after another and halts as soon as one fails. The third and fourth blocks still need answers, and both receive `Not executed: an earlier computer action in this turn failed.` Code that looks only at the first block of a response has to be changed to iterate over all of them. Where that is not possible yet, the tool parameters can restrict Claude to a single action each turn. Multi-block turns of this kind are called batch actions.